An engineering manager at a state tax agency is planning the next cycle. On the list are a module with no documentation, a gap in test coverage, one narrow fix, and a new service that has to be started from nothing. He wants to know which of these an AI tool is meant to take on.

Anthropic says Claude Code, its agentic coding tool, handles multi-step engineering work that normally takes a sprint. On the page for its webinar "Claude Code for State and Local Governments," it names four kinds:

- reading and explaining an undocumented system
- generating the missing tests
- making a targeted change with confidence
- scaffolding a new service end-to-end

Each item on the manager's list matches one of the four. Claude Code does this work from the developer's terminal, directly on the repository the developer is working in.